No error reached your client, yet the session on your self-hosted Claude Managed Agents server had no repository to work in. That combination is the expected result when the worker was started without the script that does the cloning. Check that the worker's start command in your sandbox image includes it, as in `cma-with-egress cma-with-repositories ant beta:worker run ...`. The script in question is `cma-with-repositories`.